**Launching an MCP server as a child process from Rust**

To run a Python, Node.js or executable Model Context Protocol (MCP) server over stdio, the Rust tutorial client treats the first supplied argument as the program for `tokio::process::Command`, hands the rest to `command.args`, and gives the result to `rmcp`'s `TokioChildProcess::new(command)`. Only one connection is allowed at a time: a second attempt while a session is held fails with "Client is already connected to a server". The `MCPClient` method responsible is `connect_to_server`:

```rust
async fn connect_to_server(&mut self, server_args: &[String]) -> Result<()>
```